**`MessageStream#until_done` (Anthropic Ruby SDK)**

`until_done` is a method on `MessageStream`, the streaming object that `client.messages.stream` returns in the Anthropic Ruby SDK. It is a blocking call: execution waits on that line until the stream has been read to completion, and only afterwards does the next line of Ruby code run.

```ruby
stream = anthropic.messages.stream(
  max_tokens: 1024,
  messages: [{role: :user, content: "Say hello there!"}],
  model: :"claude-sonnet-5-6"
)
stream.until_done
puts("stream finished")
```